`write_to_file` is a method on the object returned by `client.beta.files.download` in Anthropic's Python SDK, and it saves a Claude Managed Agents (beta) session output file at the path you give it. That path should be built from `f.id`, where `f` is an entry from the session's file list. The entry's `f.filename` is untrusted and must not be used as a path.

```python
import os

file_content = client.beta.files.download(f.id)
out_path = os.path.join(out_dir, f.id)
file_content.write_to_file(out_path)
```